**What `--yes` unlocks when no terminal is attached**

`--yes` lets the Anthropic CLI's `ant apply` (2.18.0 or later) carry out its plan for Claude Managed Agents resources without a terminal. Omit it in such a shell, a coding agent's for example, and the command prints the plan, exits and changes nothing. The flag stands for the approval of the user who owns the resources. A coding agent shows that user the dry-run plan first and adds `--yes` only after they say to go ahead.

```sh
ant apply --dry-run -v agents/summarizer.md
ant apply --yes agents/summarizer.md   # after the user approves
```